**Claude already returned four tool calls. Can I send `disable_parallel_tool_use` with my results to cut that to one?**

No. On the Claude API, `disable_parallel_tool_use` has no effect on tool calls that were made before the request carrying it. The four `tool_use` blocks already exist, and each of them still needs its own `tool_result` in your next user message.

The setting belongs on the request that returns `tool_use`, meaning the request Claude answers by calling your tools. In your case that was the previous request. Setting it too late in the conversation is the likely explanation whenever `disable_parallel_tool_use` seems to be ignored, so move it earlier in your loop, onto the requests where Claude may call tools.